The asset-comps writing style guide in Anthropic's anthropics/life-sciences repository names three things that Claude should not cite. The first is general medical knowledge, with "Phase 3 trials are larger than Phase 2" as the example. The second is the writer's own analytical interpretations. The third is mathematical calculations the writer performs from cited data; in that case the guide's instruction is to "cite the inputs, not the calculation."